Kofi is a backend engineer used to event listeners in Node. He wants some code to run when Claude Code starts and other code to run only when one particular slash command is typed, without reacting to every command.

A Claude Code mod handles this through its JavaScript code file, which exports a function `register(on)`. Inside it, each call to `on` attaches a hook to an event by name. A filter object can go in the second position to narrow when the hook runs:

```javascript
export function register(on) {
  on('session.start', async ($, e, next) => {
    await $.command.register({ name: 'hello-tabs', description: 'Open the hello-tabs pane' })
    return next(e)
  })

  on('command.run', { command: 'hello-tabs' }, async ($) => {
    return {}
  })
}
```

Kofi's `session.start` hook has no filter, while the `command.run` hook fires only for `/hello-tabs`. The same pattern limits drawing to panes with `on('ui.render', { component: 'Pane' }, ...)`.